`OutputConfig` on `MessageCreateParams` is where the Claude C# SDK receives a raw JSON schema for structured outputs, which make Claude's response follow that schema. Its `Format` is a `JsonOutputFormat`, and the format's `Schema` is a `Dictionary<string, JsonElement>`. Each entry's value comes from `JsonSerializer.SerializeToElement(...)`. An `AnthropicClient` sends the request through `Messages.Create`.

```csharp
var client = new AnthropicClient();

var response = await client.Messages.Create(new MessageCreateParams
{
    Model = Model.ClaudeOpus5_6,
    MaxTokens = 1024,
    Messages = [new UserMessageParam { Content = "Extract the city: the meeting is in Lisbon." }],
    OutputConfig = new OutputConfig
    {
        Format = new JsonOutputFormat
        {
            Schema = new Dictionary<string, JsonElement>
            {
                ["type"] = JsonSerializer.SerializeToElement("object"),
                ["properties"] = JsonSerializer.SerializeToElement(new { city = new { type = "string" } }),
                ["required"] = JsonSerializer.SerializeToElement(new[] { "city" }),
                ["additionalProperties"] = JsonSerializer.SerializeToElement(false),
            },
        },
    },
});
```